A scheduled verification job for the beta Access Transparency log can start exiting with status `1` after Anthropic replaces the ECDSA signing key. One cause is a release whose built-in keys predate the change, since the tool never takes keys from the API. Running the release that carries the key in use ends that failure. Anthropic publishes it on the switch date, the day the new key begins signing, so that is the day to upgrade `axt-verify`.